# The traffic path in front of Claude apps gateway on AWS

Claude apps gateway is a private HTTPS endpoint that developers sign in to through an identity provider (IdP), and that forwards their Claude Code requests to a model upstream. Anthropic's AWS example, which is a working illustration for customer-managed infrastructure rather than a supported production deployment, puts an internal Application Load Balancer (ALB) in front of the gateway and Postgres behind it.

Three security groups form a chain, and each admits one kind of inbound TCP traffic. `claude-gateway-alb` accepts port 443 from the corporate network. `claude-gateway-svc` accepts port 8080 from the load balancer. `claude-gateway-db` accepts port 5432 from the gateway.

```bash
aws ec2 authorize-security-group-ingress --group-id "$ALB_SG" \
  --protocol tcp --port 443 --cidr <your-corporate-cidr>
aws ec2 authorize-security-group-ingress --group-id "$GW_SG" \
  --protocol tcp --port 8080 --source-group "$ALB_SG"
aws ec2 authorize-security-group-ingress --group-id "$DB_SG" \
  --protocol tcp --port 5432 --source-group "$GW_SG"
```

Only the first rule names an address range. The other two name the previous group with `--source-group`. A deployment on Amazon EKS leaves `$ALB_SG` and `$GW_SG` unused.

Because a load balancer sits in front, two `listen` fields in `gateway.yaml` tell the gateway about it. `public_url` is the external `https://` origin, and any non-loopback bind requires it. The IdP `redirect_uri` and the gateway's discovery document come from this value alone; `X-Forwarded-*` headers never feed them.

`trusted_proxies` holds the source ranges of the front end. When the TCP peer falls inside one of those ranges, the gateway honors `X-Forwarded-For` and walks the chain past the trusted hops. For any other peer the header isn't honored. With the list set, per-IP sign-in rate limits and audit events carry the developer's IP address and not the load balancer's.